**Starting every terminal session in Manual mode**

To have Claude Code ask before most edits, shell commands and network actions in each terminal session on your computer, make Manual mode your machine-wide starting mode. Save `{"permissions": {"defaultMode": "default"}}` in `~/.claude/settings.json`; `default` is how Manual mode is written in configuration. You can confirm the result when a new session's status bar reads `⏸ manual mode on`. The setting is `permissions.defaultMode`, and a project or managed value for it wins over yours in terminal sessions.